**A failed check that leaves the original document unchanged**

Suppose a validation script in an Agent Skill rejects Claude's proposed edits to a PDF form. The PDF has not been modified, because the edits so far exist only in a plan file. Claude revises that file and the script checks it again, giving an objective result ahead of execution. The freedom to rework the plan is what makes planning reversible, and the script's check is what makes it machine-verifiable, in the plan-validate-execute workflow.